**Q: What kinds of events do I get from Zoom's Meeting SDK compared with webhooks or WebSockets, and what is each good for?**

According to the guide "Retrieve Meeting Details and Subscribe to Events" in the Zoom plugin from anthropics/knowledge-work-plugins, Zoom Meeting SDK events cover participant, audio/video, chat and recording events, and they suit in-meeting UI updates. Zoom webhooks (events delivered to a server over HTTP) and WebSockets (events delivered over a persistent connection) cover meeting lifecycle and participant events, and they suit backend processing. Participant events appear in both lists. The guide lists audio/video, chat and recording events under the Meeting SDK, and it lists meeting lifecycle events under webhooks and WebSockets.